Gareth trains new property managers and knows his tenant-onboarding routine by heart, yet he has stared at a blank file for an hour trying to write it down for Claude. He also has no idea how he would tell whether his draft works.

`skill-creator` handles both problems. It is a skill from Anthropic that drafts a skill together with the user and then runs it on test prompts. A skill teaches Claude a workflow, including the sequence of steps, the defaults, and what good output looks like.

The tool is available in claude.ai and in Claude Code, so Gareth can use it without opening a terminal. He works through the draft with it, drawing on his onboarding routine, and looks at how the drafted skill performs on the test prompts.